After a heavy week of writing product descriptions, an online shop owner sees that she has been billed for extra usage in Claude. She then spots a free offer to restore her usage and hopes that clicking it will bring some of that money back.

It won't. The offer is a limit reset, given occasionally to eligible Claude plans, and it acts on usage limits: depending on the type, it refills the five-hour limit, refills the weekly limit, or returns weekly usage spent on Fable models and refills any five-hour limit. Extra usage that has already been billed isn't refunded, and her usage credit balance stays exactly as it was. She can still use the reset from Settings > Usage to restore her allowance for further work, bearing in mind that it can't be undone.